More than 20 positions appended in a single turn is enough to make a Claude API loop rewrite its entire conversation to the prompt cache on each request, even with payloads that match byte for byte. Nothing surfaces in cache diagnostics or in a payload diff. When tallying positions, treat a parallel tool-call run as one. The mechanism is the 20-block lookback window: the oversized turn pushes the previous cache entry out of its reach.